**It worked in the team channel but not in the side conversation**

Marcus, a backend developer, often asks Claude about incidents in his team's Slack channel, where an admin attached a connection for that purpose. He moves a discussion into a private message with two teammates and Claude, asks a similar question, and finds that Claude can't use that connection.

This is how Claude Tag scopes access in a group DM, a Slack direct message among several people. There, Claude uses the connections, instructions, and repositories that an admin set for the workspace and the organization. A connection that an admin attached to one channel doesn't apply in a group DM.

For work that depends on the channel's connection, Marcus should ask in that channel. The group DM suits tasks that need only what the admin set at the workspace or organization level.